`ANTHROPIC_IDENTITY_TOKEN_FILE` is set to `/run/swa-agent/anthropic/token` when an Idira Secure Workload Access (SWA) workload uses spiffe-helper for Workload Identity Federation. That path holds the JWT-SVID, the short-lived identity JWT that spiffe-helper writes and keeps current. The Anthropic SDK doesn't read it just once: it rereads the file each time it needs a new access token. Make the file readable only by your workload, since any process that can read it can call the Claude API as that workload.